**Troubleshooting Sign in with Claude (beta)**

**The "add Claude to my account" form's contents travel on with the redirect.** Check the status code. A 307 sends the form's contents onward, so respond with 302 or 303. While there, look at your Content Security Policy: if it has a `form-action` directive, `https://auth.claude.com` belongs in it.

**Claude was linked to a different account than the form showed.** Verify three safeguards. The form carries the account's ID, and the handler continues only if it matches the account in the browser's session. The server stores that session's account ID together with `state`, `nonce`, and the code verifier. Just before the code exchange, the callback handler confirms the stored account is still logged in. A mismatch or a logged-out browser leads to an error page with no exchange.

**A user who registered with Claude can't get in anymore.** Some people in Claude Enterprise organizations can't sign in with Claude even after signing up that way. Another cause is a deleted Claude account, which Anthropic doesn't report to your app and which ends that login method. You decide how to treat the account in your product. Both cases call for another way to log in on every account.

**An app that opens your login page receives its result unsafely.** That page has to be the app's OAuth server as RFC 8252 describes. The app supplies its own `state` and code challenge, checks `state` when it returns, and redeems the code with its verifier. The page hands over only a single-use code, by redirect to a registered URI received on the device and matched exactly apart from a local URI's port. When an HTTPS URI opens in a browser, its server drops the code and redirects to an error page.